An engineer at a game studio has connected Claude to an internal build-status service and now has to write the operations runbook. What must the studio keep doing itself?

The connection is an MCP tunnel on Claude Platform (research preview), which links a workspace to private Model Context Protocol (MCP) servers through a proxy running in your network. The shared responsibility model assigns these duties to your organization:

- Secure tunnel tokens and TLS private keys.
- Manage the server certificate and renew it before expiry.
- Configure OAuth on every MCP server.
- Restrict network access for the proxy and the MCP servers.
- Follow Anthropic's deployment guidance for MCP tunnels.
- Notify Anthropic if you suspect a breach.

The studio also answers for all content and traffic crossing the tunnel, and for complying with applicable third-party acceptable-use policies. That includes the policy of Cloudflare, whose network carries the tunnel.